**When I review what Claude Tag did from a Slack channel, what name should I look for in each tool?**

Look for Claude's own accounts, because a channel session acts under a service-account identity. In Slack, its messages come from the Claude app. On GitHub, commits and pull requests show the Claude GitHub App, and each pull request links back to the Slack thread that produced it. For any other connected service, check that service's audit log for the service account an admin provisioned. One case differs: if someone allowed Claude to use their personal claude.ai connector for a task, that part of the work is recorded under that person's name.